Before shipping a long-running assistant that counts on the Claude Messages API to summarize earlier turns by itself, a developer should check that each such request sends the required beta header. Adding the compaction edit to `context_management.edits` is one requirement, and the header is a separate one. For threshold compaction, the beta feature behind those automatic summaries, the header value is written with hyphens between year, month and day: `compact-2026-01-12`.